`async_tools_unsupported` is an error code that Claude Managed Agents (beta, header `managed-agents-2026-04-01`) returns with status 400 while you create a session with async tools. The code covers two different errors, and the message text tells them apart. One message contains `does not support async tools` and points to a model. The other contains `is not available for this session` and means Anthropic doesn't offer async tools to that caller or configuration.